**Nothing crashed, as far as I know, but starting a second session against the same memory store on one machine logged `something already exists at the memory store's path`. How come?**

A crash isn't required. A Claude Managed Agents (beta) self-hosted worker logs that line in two situations. One is that another session on the same filesystem is currently using the path, which matches what you describe. The other is that a previous session's worker was killed before its teardown ran, leaving the store's directory behind.

If you want both sessions running at the same time, you have to isolate the sessions that share the store. Leave the directory alone while a worker still runs a session on that path.